A teacher who works with advanced learners keeps receiving "challenge" activities that amount to two more readings making the same point. She wants a way to tell real stretch from extra volume.

Anthropic's `k12-lesson-differentiation` skill gives Claude a check for this in rule R7 of its social studies reference, called the above-level extension quality test. An extension is the added work for students in the above tier, and every one must answer this question: "what new disciplinary thinking does this require that the at-level student isn't already doing?"

The test names three grounds for rejection:
- more sources covering the same argument
- a notation or vocabulary swap only
- restatement

Her two extra readings fall under the first ground, because they add material without asking for any thinking beyond what the at-level student already does. Under the test, an extension of that kind is rejected.